An integration test for an invoice-matching service fails about one run in five. It sends a message to a Claude Managed Agents session, opens the live event stream, and asserts that `session.status_running` appears. On the failing runs the agent did the work, yet that event never came.

The status change happened before the test connected. Events emitted ahead of the stream's opening, fast status transitions among them, are never delivered on that stream, so a longer timeout changes nothing. They are still readable in the session's event list. With the Python SDK's beta namespace:

```python
history = client.beta.sessions.events.list(session_id=session.id)
for ev in history:
    print(ev.id, ev.type)
```

That call maps to `GET /v1/sessions/{id}/events`. The lasting repair is to reorder the test so that it opens the stream before it sends the message.